Before launching a freight-quoting agent, a platform engineer lists every place where code written by an agent can execute. She has counted the workers and assumes that the server itself never runs such code.

Her list is missing dynamic workflows. On a self-hosted Claude Managed Agents server, dynamic workflows run agents' scripts inside the server. The feature is in beta, and it is on by default, so a newly installed server has it enabled even if nobody on the team chose it.

This is the opposite default from features such as MCP servers, Git repositories and web tools, which stay off until they are set up. The engineer should add the server to her list and decide whether to keep dynamic workflows on.